`allowedMcpServers` and `allowManagedMcpServersOnly` work as a pair in Claude Code managed settings, giving a platform team an allowlist over the MCP servers added by engineers, projects, and plugins. The first key holds the list. The second makes that managed list the only allowlist in effect.

```json
"allowManagedMcpServersOnly": true,
"allowedMcpServers": [
  { "serverUrl": "https://deploy.example.com/*" }
]
```

Set alone, `allowManagedMcpServersOnly` restricts nothing. Without `allowedMcpServers` in the managed settings, Claude Code loads any server that gets past the denylist.